**Where to find an outcome's ID after defining it in Managed Agents**

An application that defines an outcome for a Claude Managed Agents session, and then wants the outcome's identifier, finds it in the event that the platform sends back. In this beta API, a `user.define_outcome` event is echoed, and the echo includes two fields beyond the `description`, `rubric` and `max_iterations` of the request shape. One is the identifier, `outcome_id`. The other is named `processed_at`.